**Q: I assumed a customer's OAuth token in Linked billing acts as the customer, inside their own workspace. Right?**

No. In Linked billing (beta on Claude Platform), a request made with a customer's own OAuth access token counts as your app's operator service account, the non-human account as which your back end calls the Claude API. It runs in the app's default workspace, which belongs to your organization. What the token ties to the customer is billing: it can bill that customer and nobody else.

That is one of two ways the operator service account bills. In the other, it authenticates with its own credential and names the user profile of the customer to bill.